A sales engineer opens a customer request made up of a phone photo of a marked-up print and a forwarded email thread with the real requirement four messages down. He needs to know whether the shop should bid. The `customer-inquiry-intake` skill in Anthropic's Claude for Manufacturing plugin handles a request for quotation (RFQ) in whatever shape it arrived, including drawing packages, 40-line spreadsheets and portal exports. Saying "an RFQ came in" or "should we bid this job?" starts it. Everything is pulled into one consistent form in which each field names the file and page it came from. Requirements never stated are kept apart from requirements stated two different ways, because the two need different things from him. The skill then checks the job against what the plant can actually build, names the specific constraint if one fails, and recommends bid or no-bid. The decision stays with him.